**Thinking about rollout risk: if a teammate ships a bad system prompt to our documentation agent, does every lead agent that delegates to it pick it up immediately?**

Existing lead agents won't see it. Claude Managed Agents (beta) snapshots a lead's configuration, including its `subagents.predefined_agents` list, when the lead is created or updated. Each referenced agent stays pinned to the version resolved at that moment, and later edits to its definition don't flow through.

Good changes are held back in the same way. To adopt a newer version, update the lead so that its list references it, for example:

```json
{ "type": "agent", "id": "agent_01Lm4cV8yQ2tNs7XbKdR5h", "version": 2 }
```

An entry without `version` resolves to the latest version whenever an update sends the list, so sending it that way would pull in your teammate's edit.